**Authenticating and running on Amazon Bedrock from TypeScript**

Using an API key with the Bedrock SDK became supported on 2026-04-01, in release 0.82.0 of `anthropic-sdk-typescript`. Bypassing local auth requirements had been an option since 2025-05-15, when release 0.51.0 gave the Bedrock client `skipAuth`. Projects on edge runtimes got improved Bedrock support from release 0.57.0 on 2025-07-21. The latest of these four Amazon Bedrock additions was a new client, named Bedrock Mantle, which appeared in release 0.85.0 on 2026-04-07.